# Comparison: IM-Confirmed and Not IM-Confirmed Math Lessons in `k12-lesson-plan-creation`

The math reference of Anthropic's `k12-lesson-plan-creation` skill, part of Claude for Teachers, sorts every lesson into one of two branches before drafting, depending on whether the teacher is likely using the Illustrative Mathematics (IM) curriculum.

**How the branch is chosen.** Signals count wherever they occur in the conversation. They include an explicit name ("IM", "Illustrative Mathematics", "IM 360"), IM terminology (MLRs, cool-down, "Stronger and Clearer Each Time", references to IM units or lessons), or context that makes IM use probable. If signals are present, the lesson is IM-confirmed; otherwise it is not.

**What both branches share.** Each runs Launch → Explore → Discuss → Synthesize → Exit Ticket. Overall timing and the timing of each section must be realistic, and the lesson must not be overloaded.

**Where they differ.**

| | IM-confirmed | Not IM-confirmed |
|---|---|---|
| Talk routines | Compare and Connect, Stronger and Clearer Each Time, Think-Pair-Share | Think-Pair-Share, Turn-and-Talk |
| MLRs (Mathematical Language Routines) | Knowledge Graph recommendations, or the defaults below | No MLR names |
| IM vocabulary | Used | Forbidden, including Compare and Connect and Stronger and Clearer Each Time |

When the Knowledge Graph offers no MLR recommendation, the IM branch defaults to MLR 2 (Collect and Display) in Explore, MLR 7 (Compare and Connect) in Discuss, and MLR 8 (Discussion Supports) where discussion needs support. IM-confirmed plans also name 2–3 SMPs (Standards for Mathematical Practice) verbatim in Section 1 and keep a teacher-friendly rather than academic tone. Think-Pair-Share is the one named routine that appears on both sides.